A small or medium business owner who wants to know whether their growth engine is really working needs several things read together: how sales trend in each channel, how the funnel converts, what campaigns return, which products do best and worst, and how customers feel. Anthropic's Small Business plugin, kept in the anthropics/knowledge-work-plugins repository on GitHub, gathers these from any connected tools and finishes with three growth actions for the week through a skill named growth-pulse.